**`claude agents` after a reboot**

`claude agents` opens agent view, the Claude Code screen (in research preview) that lists your background sessions. A background session is a full Claude Code conversation that keeps running without a terminal attached. It does not keep running through a power-off: shutting down or restarting the machine stops every running background session. Once the machine is back on, this command is how you see those sessions again:

```bash
claude agents
```